Two years matter when tracking US copyrights: 1978 and 1964. A work created in 1978 or afterward has no maintenance requirement. An older work may have been subject to renewal obligations, and one from before 1964 gets flagged so that an attorney can review it. This is the treatment of US copyright given by the ip-legal portfolio skill in Anthropic's claude-for-legal GitHub repository.